**In my Zoom Virtual Agent iOS app I was planning to let the chat page get going first and attach my scripts and message handlers once the user starts interacting. That should be fine, shouldn't it?**

That order breaks a hard guardrail in the `virtual-agent/ios` skill of the partner-built Zoom plugin, found in Anthropic's knowledge-work-plugins repository. The rule reads: "Register scripts and handlers before web interaction."

In the skill's integration model, the script in question is the `WKUserScript` that injects `window.zoomCampaignSdkConfig`, and the handlers are the message handlers for the exit, common and handoff flows. Both need to be in place before interaction with the web content in the `WKWebView` begins, so move that registration ahead of it.